**The working directory: when staged files must be there**

The working directory of a self-hosted sandbox in Claude Managed Agents (beta) is the destination for session-specific files, and the deadline for placing them is before any tool runs. Anthropic mounts no files or GitHub repositories into these sandboxes, so your code supplies them. After reading the file references from the session's `metadata`, complete the staging first and let tool execution follow.